**Letting the callback know who is knocking**

A developer of a code review bot has written a small web service that signs statements on request. Their self-hosted Claude Managed Agents server calls this service, then exchanges each signed statement for a short-lived model gateway token. The developer wants the service to answer the server and reject strangers.

In the `oauth_exchange` credential supplier, that service is the assertion callback, and `assertion.auth` sets how the server authenticates to it. One option is a client certificate:

```yaml
auth: { type: mtls, cert_file: /etc/callback/client.pem, key_file: /etc/callback/client.key }
```

A team whose service checks bearer tokens can have the server read one from a file instead:

```yaml
auth: { type: bearer_file, token_file: /etc/callback/token }
```

Either line goes under `inference.credentials.assertion` in the server's settings file, next to the callback's `url`. It covers the call from the server to the callback.